A watchdog in a flight-delay dashboard cancels and retries any streamed request that sends nothing for two seconds. Since the developer added step-by-step notes from Claude Sonnet 5.6, the watchdog keeps firing just before a note would have appeared.

The stream is healthy and the timer is too tight. The notes are progress updates, which Claude writes between tool calls for the person watching. They are in beta on the Claude Messages API, turned on with `thinking.display` set to `"updates"` plus the beta header `thinking-display-updates-2026-08-18`. In a stream, a pause of several seconds before a progress update is normal.

The developer should loosen the idle limit so that several quiet seconds do not count as a failure, and keep the previous status line visible until Claude Sonnet 5.6 delivers the next one.